A Claude Tag Bundle's instructions have two limits on where they show up. First, changing them with Update Bundle doesn't reach running sessions, which keep the instructions that they started with. Second, they never appear in a Slack channel's or workspace's settings, even in a read of what applies in a channel. Both limits hold for the Claude Tag API, which is in beta and available only to Claude Enterprise organizations.